`client_id` settings matter during agent identity key changes when self-hosted Claude Managed Agents uses workload authorization grants. The client registration for each `client_id` setting counts as a receiver, meaning a party that needs the new public keys, in both a planned change and a leak. Each authorization server counts as one too. Every key set that you publish goes to the administrator of every authorization server.